contenta-cad, a component of the 3D CAD Converter plugin for Claude, comes with a description of when it should be used. The marketplace listing says to use it when the user asks to convert STEP, IGES or BREP files into STL, OBJ, 3MF, glTF/GLB, FBX, PLY or other formats. A request to turn a BREP file into a PLY file, for example, matches that description.